**Q: I'm putting together an inventory of what our integrations expose. Which Chamelio tools does Claude get for finding and fetching documents?**

The Chamelio connector, which links Claude to the Chamelio platform for in-house legal teams, includes seven document and search tools:

- `search_documents`
- `global_search`
- `get_document`
- `get_signed_documents`
- `download_file`
- `list_document_types`
- `list_org_fields`

On the document side, Chamelio says the connector lets Claude search contracts by name or structured fields, read extracted fields, summaries and attributes, and get download links for signed documents from completed workflows. All seven tools run as the signed-in Chamelio user, and according to Chamelio the connector never edits or deletes contracts.